How many requests should a test mock expect? A developer on a parking-garage sublease tool is writing Python tests for long-document summaries on the Claude API, based on Anthropic's meta-summarization example, which summarizes chunks and then merges the results.

The count is one call per chunk plus one final call. `chunk_text(text)` cuts 20,000-character pieces, and `summarize_document()` sends one piece to Claude in one request. The default model is Claude Opus 5.6.

```python
def summarize_long_document(
    text, details_to_extract, model="claude-opus-5-6", max_tokens=16000
):
    chunk_summaries = [
        summarize_document(
            chunk, details_to_extract, model=model, max_tokens=max_tokens
        )
        for chunk in chunk_text(text)
    ]
    # Then one more client.messages.create request
    # combines chunk_summaries and its text is returned.


long_summary = summarize_long_document(document_text, details_to_extract)
```

Here `document_text` is the extracted sublease text and `details_to_extract` lists the aspects to cover. A 100,000-character sublease yields five chunks, so the mock should expect six calls.